While converting an old instrument file, a research technician finds a column of numbers with nothing in the header to say how they are measured. From years at the bench she is fairly sure what the unit should be, and she is tempted to type it in.

The instrument-data-to-allotrope skill, which ships in the Bio-Research plugin in anthropics/knowledge-work-plugins, has a unit handling rule for conversion to the Allotrope Simple Model (ASM) that settles this. Only units explicitly present in the original instrument data may be used. When a value has no unit specified, its unit is written as `(unitless)`, and the skill's field classification guide says "Do NOT infer units based on domain knowledge."

So the technician leaves her guess out. A reading without a stated unit looks like this absorbance value from the guide:

```json
"absorbance": {"value": 0.5, "unit": "(unitless)"}
```